Permanently removing a Managed Agents session on Amazon Bedrock from a shell takes one curl command and five variables: `AWS_REGION`, `SESSION_ID`, `AWS_ACCESS_KEY_ID`, `AWS_SECRET_ACCESS_KEY` and `AWS_SESSION_TOKEN`.

```bash
curl https://bedrock.$AWS_REGION.amazonaws.com/anthropic/v1/sessions/$SESSION_ID \
    -X DELETE \
    -H 'anthropic-version: 2026-10-21' \
    -H 'anthropic-beta: managed-agents-2026-04-01' \
    --aws-sigv4 "aws:amz:$AWS_REGION:bedrock" \
    --user "$AWS_ACCESS_KEY_ID:$AWS_SECRET_ACCESS_KEY" \
    -H "x-amz-security-token: $AWS_SESSION_TOKEN"
```

The region appears twice, once in the host name and once in the `--aws-sigv4` option. This request invokes the Claude API's beta Delete Session (Amazon Bedrock) endpoint.